# Questions and answers: matters, evidence and the memo in `oss-review`

These answers concern the `oss-review` skill, an open source license compliance check in the `ip-legal` plugin of Anthropic's claude-for-legal repository.

**Does a review have to be tied to a matter?**
Only when matter workspaces are enabled. Claude checks `## Matter workspaces` in the practice-level CLAUDE.md. For in-house users the default is disabled, and the skill then works from practice-level context. If workspaces are enabled and no matter is active, Claude asks: "Which matter is this for? Run `/ip-legal:matter-workspace switch <slug>` or say `practice-level`."

**What happens once a matter is active?**
The skill loads that matter's `matter.md` for matter-specific context and overrides, and it writes outputs to `~/.claude/plugins/config/claude-for-legal/ip-legal/matters/<matter-slug>/`. Files of other matters are never read unless `Cross-matter context` is `on`.

**Is package metadata enough to identify a license?**
No. Claude is told to read the actual license text as well, since package metadata can be stale and LICENSE files can be wrong.

**What is added when the team is open-sourcing its own code?**
For such outbound code, Claude checks that the chosen outbound license is compatible with every embedded dependency.

**How is the memo laid out?**
It has seven parts, in this order:

1. Work-product header
2. Bottom line
3. Top-of-memo flags
4. Per-package blocks grouped by severity
5. Jurisdiction note
6. Outbound check, if applicable
7. Approval routing